**Why a subagent's plugin appears as `"third-party"` in Claude Code telemetry**

When a finished subagent came from a plugin outside the official marketplace, Claude Code exports the plugin's name as `"third-party"` by default; `OTEL_LOG_TOOL_DETAILS=1` turns that replacement off. A plugin from the official marketplace is named exactly as it is. For plugin-provided agents, the OpenTelemetry event `claude_code.subagent_completed` carries this name in `plugin.name`, together with a second attribute, `plugin_id_hash`.